**Troubleshooting: switching Claude Pro from monthly to annual billing**

**I can't find where to switch.**
The option is reached through the billing settings. Open Settings > Billing and look for your Pro subscription details, where an "Adjust plan" control sits beside them. Clicking it leads to the upgrade page, and "Get Pro annual plan" is the choice to select there. Review the annual price on the screen that follows, then finish by clicking "Confirm subscription."

**My first annual invoice has an extra line that I don't recognize.**
Check whether it is the credit for your old monthly subscription. After a Pro plan changes to annual billing, the credit for unused monthly time is listed on the first annual invoice as a separate line item.

**My next billing date is different from my usual renewal day.**
This is expected. Switching resets the schedule so that the next billing date falls one year after the day you switched. Someone who changes to annual billing on September 3, for example, is next billed on September 3 a year later.

**I switched to annual billing and now want to cancel.**
Cancellation remains available. You can cancel the Claude Pro subscription from your billing settings at any time, including after the move to an annual plan.